**Q: My understanding is that Atlan's AEO Skills plugin will rewrite my weak pages and publish them once it finds the problems. Is that right?**

No. The Claude marketplace listing for "AEO Skills: AI Visibility Audit and Reports" says: "It reports and advises: it does not write or publish content." Atlan's plugin tells you whether AI search can reach your pages, whether it cites them, and what to improve, but drafting and publishing content fall outside what it does. It is meant for answer engine optimization (AEO), generative engine optimization (GEO) and AI SEO, and it serves those purposes through audits, checks, tracking and reports.